At a property management software company, a developer maintains a rent-forecasting service on the Claude API under an agreement that prompts are not stored. Analysts want to skip the service for quick questions, chatting in the company's Claude Teams interface and working on spreadsheets with Claude for Excel. They ask whether the agreement follows them there.

Neither route is covered. Zero data retention (ZDR), here Legacy ZDR, means that Anthropic does not store prompts or responses at rest after the API response returns, except to comply with law or combat misuse. The Claude Teams and Claude Enterprise product interfaces are not ZDR-eligible, and Claude for Excel is not currently ZDR-eligible. The one exception is Claude Code on Claude Enterprise, which has a separate ZDR offering for qualified accounts.

Work meant to stay under the agreement should go through the service's eligible Messages API features.